**Briefing: checklist and document tools in the BoldTrail BackOffice plugin**

*What it is.* The Claude marketplace on claude.com carries a plugin called BoldTrail BackOffice. According to its listing, the plugin simplifies real estate transactions and automates back-office tasks, and the listing calls it "built for faster, smarter workflow." This briefing covers two groups of the tools that the listing names.

*Checklists and tasks.* The listed tools in this group include eight names. Two of them differ only by a plural: `add_transaction_checklist` and `add_transaction_checklists`. Alongside them sit `create_transaction_checklist_task` and `delete_transaction_checklist`. Buyer offers have their own checklist tool, `apply_buyer_offer_checklist_template`. Completion is split into two tools, `complete_transaction_task` for transaction tasks and `complete_buyer_offer_task` for buyer offer tasks. The remaining tool is `approve_task_exemption`.

*Documents and e-signature.* E-signature means signing a document electronically. The listed tools here include two named for signature packages, `create_signature_package` and `convert_document_to_signature_package`. A third, `approve_review_document`, is named for approving a document under review, and a fourth is `assign_document_to_transaction_task`.

*Where the groups meet.* The name `assign_document_to_transaction_task` mentions both a document and a transaction task, so it touches both groups. Each group also holds one tool whose name begins with `approve_`: `approve_task_exemption` on the task side and `approve_review_document` on the document side.